**Q: I assume I have to type something like "open my Notion page" to Claude before the app will show up. Is that how it works?**

No prompt is needed. Anthropic's November 10, 2026 update to interactive connectors, the integrations that bring a tool's interface into Claude, lets you open a connected tool directly, without having to write a Claude prompt first. You can open it and work in it on your own. When you want Claude's help, you ask from the same screen, with the tool still open. This applies where the tool's connector supports the feature.